Someone working in Claude who wants precipitation forecast minute by minute, an outlook by the hour or by the day, or notice of severe weather can get these from one marketplace plugin. The plugin is AccuWeather®, whose listing offers Minute-by-Minute® precipitation forecasts, hourly and daily forecasts, and severe weather notifications.